Four cases escape the Anthropic SDK for TypeScript's review rule against added runtime checks. They are an optional value's null check, a value that decides a security or permission question, a tool runner parsing model tool input into the declared type, and a read into a possibly non-object error body that would otherwise throw (fields still pass through as-is). Otherwise, REVIEW.md in anthropic-sdk-typescript makes a dispensable new check of an API response, model tool input included, or of input the caller's types cover, an Important finding. Being more robust, more idiomatic, or giving a clearer error for a value that would fail anyway doesn't count as a reason.